**Troubleshooting: Claude doesn't mention my PostModelSwitch guidance**

*Setup.* In Claude Code v2.1.251 or later, a `PostModelSwitch` hook runs after the session's model changes and can add text to Claude's context. This configuration adds a note whenever the session moves to an Opus model:

```json
{
  "hooks": {
    "PostModelSwitch": [
      {
        "matcher": ".*opus.*",
        "hooks": [
          {
            "type": "command",
            "command": "echo 'On Opus, delegate implementation work to subagents.'"
          }
        ]
      }
    ]
  }
}
```

*Symptom.* After switching, you ask Claude what guidance it has about the current model, and the note is missing or shows up late.

**Check the output channel.** Claude Code accepts plain-text stdout from a hook that exits 0, or an `additionalContext` string in JSON output. If you replaced the `echo` with a script, confirm that it writes to stdout and exits 0, or that its JSON includes `additionalContext`. The text reaches Claude with the next request after the switch.

**Check the hook's speed.** Once you send your next prompt, Claude Code waits up to five seconds for an unfinished hook. If the hook is still running after that, the request goes out without the output, and the output is attached to the following request. A note that appears one prompt late points to this cause. Make the script faster, or ask again on the next prompt.

**Check how many switches happened.** Suppose you ran `/model opus` and then changed to a Sonnet model before typing a prompt. Only the output for the last switch's target model is delivered, so the Opus note never reaches Claude.

**Check whether the session's model changed at all.** A model from a fallback model chain that serves a single turn leaves the session's model unchanged, and Claude Code runs no `PostModelSwitch` hooks for it.